**Reviewing what each teammate returned**

After a multiagent run in Claude Managed Agents (beta), the exact report each subagent delivered through `send_to_parent` can still be read, and so can what the advisor (the model the coordinator consults) said. One caution applies: the advisor's text may be withheld, which leaves an empty string that code should handle with a fallback. These messages are the `agent.thread_message_received` events in the session log, which the Python SDK retrieves with `client.beta.sessions.events.list`.

```python
events = client.beta.sessions.events.list(
    session.id, limit=1000, betas=["managed-agents-2026-04-01"]
)
for ev in events:
    if ev.type != "agent.thread_message_received":
        continue
    text = "".join(b.text for b in ev.content if b.type == "text")
    label = (
        "advisor guidance"
        if ev.from_agent_name == "anthropic.advisor"
        else f"send_to_parent from {ev.from_agent_name}"
    )
    print(label, text or "[redacted]")
```